**Signing out of sites in Claude's built-in browser**

*How do I log out of everything in the Claude Desktop browser? Any side effects?*

Open the browser panel's **⋮** menu and select **Clear browsing data**. That signs you out of your sites in the built-in browser, where logins otherwise stay saved across sessions until they expire.

Expect two consequences. You'll need to sign in to your sites again the next time a task calls for them. The browser in Claude Code may be signed out too, so if you also use Claude Code, be ready to sign in again there.